Bookkeeper Gerald has saved a detailed set of design instructions and supporting files in Claude for client presentations. He worries that Claude reads all of that material even when he asks an unrelated question about wording an email.

Claude Skills avoid this through progressive disclosure, meaning that a Skill's content loads in stages. When Claude works on a task, it first scans the Skill's metadata, which is the description at the top, to judge whether the Skill is relevant. Only if the Skill matches does Claude load the full instructions. Reference files load later still, and only when they are actually needed. For a task his design Skill doesn't match, Claude goes no further than the description. Skills require code execution and file creation to be on in Settings > Capabilities > Skills.